**Q: What do `mismatch_class` and `contradicted_by` tell me? In my claude-for-manufacturing dataset the second one is blank nearly everywhere.**

Both columns describe join problems in the consolidated dataset, the workbook emitted by the `data-consolidate` skill. `mismatch_class` is an integer from 1 to 8 that identifies the kind of failure, with the classes defined in that skill's reference file `mismatch-classes.md`. It is null when the row is matched. `contradicted_by` is set on a class 6 row only, which explains the blanks: on every other row it is null. On a class 6 row it names the source and record showing that the missing activity did happen. The contract's example value is `quality_ncrs.csv NCR-2026-0141`.